A bookkeeper for a dental practice plans to hand Claude the practice's projection workbook and have another year added. Her goal is a spreadsheet that she can open and recalculate. A description of formulas to retype by hand would not save her much time.

One setting has to be in place before she asks: file creation must be enabled in Claude's settings. It is a requirement for Claude to produce an extended version of the spreadsheet with working formulas.

So her steps are to check settings and turn on file creation, upload the workbook to the chat so that Claude can read the formulas and trace cell references, and then request the additional year. Claude builds the extended file following the workbook's original patterns.